The `effort` key inside `output_config` sets how much Claude Sonnet 5.6 thinks, and no other Messages API request parameter does that job. Its `low` value is the way to keep thinking to a minimum, since thinking can't be turned off on this model. In the Python SDK the argument is:

```python
output_config={"effort": "low"}
```

At this level Claude Sonnet 5.6 thinks less and may skip thinking entirely when a request is simple. The cost is that the model also does less checking of its own work.